After claude.ai refuses to disconnect a Slack workspace or Enterprise Grid, switching to the Claude Tag API (beta, Claude Enterprise organizations only) doesn't help, because the API lacks that operation in either state of the mode. Attaching a Bundle to a group direct message is in the same position, as is a refused setting change on the Slack defaults, the **Slack** page of Claude Tag in claude.ai. For changes like these, an organization owner must first turn off Claude Tag read-only mode.